**Intake checklist for an internal platform team fielding Claude requests**

When another department asks for a Claude feature, check first whether one of Anthropic's in-depth production guides already covers it. Claude is designed to excel in a variety of tasks, and five common use cases have guides: ticket routing, customer support agent, content moderation, legal summarization and commerce agent.

1. **Find the verb in the request.** Words such as classify, chat, filter and summarize point toward different guides.

2. **If the request is to classify or route,** and the items are customer support tickets, send the requester to the ticket routing guide. It holds best practices for having Claude classify and route tickets at scale, which suits a help desk that can no longer sort its queue by hand.

3. **If the request is for a chatbot that talks with customers,** use the customer support agent guide. Its subject is building intelligent, context-aware chatbots with Claude in order to enhance support interactions.

4. **If the request is to filter or moderate,** for example the comments under product reviews, open the content moderation guide. It covers content filtering as well as general content moderation, with techniques and best practices.

5. **If the request is to summarize legal documents,** point to the legal summarization guide. It shows Claude summarizing such documents so that key information is extracted and research is expedited.

6. **If the request is for a shopping or merchant agent,** assign the commerce agent guide.

7. **Record the matching guide on the intake form.** A request with two parts, such as sorting tickets and chatting with customers, gets two entries.